bunq, the European neobank, chose Claude after extensive A/B testing. Anthropic's bunq customer story reports that in those tests Claude consistently excelled at the complex planning that bunq's support scenarios require. It reasoned through multi-step problems while keeping the precision needed for bunq's agentic workflows, in which AI works together with code to solve problems. bunq's Machine Learning Engineering Lead summed up the result: "When we benchmarked the best models, Claude came out on top."